**Q: I assume `alert-coverage.md` from the oncall-kit setup is a throwaway artifact I can delete once setup is done. Correct?**

No, it is meant to stay. The `oncall-setup` skill in Anthropic's oncall-kit repository has Claude write the alert-coverage report, which grades the team's alerting against its past incidents, to `alert-coverage.md` at the repo root during Phase 1 (Mine). The file lives there permanently. Proposals that come out of later incidents are appended to it, along with the decisions made on them. That running record has a specific purpose: when the team declines a proposed alert change, the decision is on file, so the same proposal isn't made again.